Some Claude Tag Bundle credentials are edited in claude.ai, and the beta Update Bundle Credential endpoint of the Claude API is not the way to change them. A Bundle credential is a secret kept by a Bundle for an outside service. The ones that belong in claude.ai are identified by a single field on the credential object: their `read_only` value is true.